Collect three things before reporting that an AWS account, Google Cloud project, or Azure subscription won't verify or link in the Verification Portal: the exact message you received, the account's ID, and the name of your organization. Quote the message word for word, for example “No Claude Platform organization was found for this account”. These items belong in any request to Anthropic support or your Anthropic account team about a linked cloud account.